**`anthropic_`-prefixed message parts such as `anthropic_image`**

`anthropic_image` is an example of the fallback message part in the OpenTelemetry message attributes of Claude API and Anthropic SDK spans. Content blocks for text, thinking, tool use and tool results map to GenAI conventions parts. Any other block gets a part named after the block's `type` with `anthropic_` in front, so `image` becomes `anthropic_image`. Such a part has no other fields.